Tomás owns a print shop and writes his instructions for Claude as short commands: always do this, never skip that. He worries about what happens when an odd order arrives that his commands didn't anticipate.

That worry matches a point in the skill authoring reference of Anthropic's Small Business plugin, which tells authors to explain the reasoning behind a skill's steps. By its account, a skill that says "always check X" gets followed literally and breaks on the edge case. One that says "check X, because Y happens otherwise" gets handled sensibly when the situation is slightly different. The reference's step template carries the same instruction: say what to do, and explain why where the reason isn't obvious. Tomás goes through his commands and adds to each one the consequence it is meant to prevent.